**Turning the model's doubts into data for ranking**

When a reviewer reports everything it finds, shaky and minor items arrive mixed with serious ones, and a later step needs some basis for ordering them. The model's own judgment can supply that basis if it is written down rather than used to discard findings. Claude Sonnet 5's recommended review prompt therefore requests a confidence level and an estimated severity per finding:

```text
For each finding, include your confidence level and an estimated severity so a downstream filter can rank them.
```